**Q: Zoom Meeting SDK, Windows, C++. How do I turn off the default meeting window and use my own?**

Enable Custom UI mode by setting `ENABLE_CUSTOMIZED_UI_FLAG` on the `InitParam` during SDK initialization, before you call `InitSDK(initParam)`:

```cpp
InitParam initParam;
initParam.strWebDomain = L"https://zoom.us";
initParam.emLanguageID = LANGUAGE_English;

// CRITICAL: Enable Custom UI mode
initParam.obConfigOpts.optionalFeatures = ENABLE_CUSTOMIZED_UI_FLAG;

SDKError err = InitSDK(initParam);
```

The flag decides who supplies the interface. Leave it out and the Zoom Meeting SDK for Windows creates its own default meeting window. Set it and the SDK creates no UI at all, so your app must provide everything. The Zoom plugin for Claude marks this line as critical on its Custom UI architecture page.